**How do I get from the AWS CLI into Anthropic's Verification Portal when applying to offer Enterprise Frontier Safeguards on Bedrock?**

Through a token that the application command hands back. With outbound identity federation already on in your AWS account, start the Enterprise Frontier Safeguards (EFS) platform application on Amazon Bedrock:

```bash
aws bedrock start-trusted-access-program-account-application \
  --program-identifier anthropic-efs-platform \
  --region us-east-1
```

Copy `applicationToken` from the response and put it at the end of this link:

```text
https://portal.anthropic.com/partner-login/aws#applicationToken=<application token>
```

Opening it takes you to the Verification Portal. You have an hour to open the link, so run the command when you're ready to continue. Handle the finished link as a secret.